**The interleaved thinking beta**

The beta identifier `interleaved-thinking-2025-05-14` changes when Claude thinks during a Claude API request that uses extended thinking (a fixed budget set by `budget_tokens`). With it, thinking can also follow tool results, provided the model is one where interleaving works. Leave it out and there is a single round of thinking, at the start of the turn. One exception matters: Claude Opus 4.6 ignores the beta, and adaptive thinking is the way to get thinking after tool results on that model.